To localize a mobile game into eight languages, a developer has one lead agent hand each language to a helper agent, and all the helpers work at the same time. The lead must keep them going for a long stretch, pass along glossary changes and coordinate with a separate agent that handles artwork. On Claude Opus 4.8, the developer wrote extra code to babysit this arrangement.

Claude Fable 5 is a better fit for the lead role. The helpers are subagents, and compared with Claude Opus 4.8, Claude Fable 5 is significantly more dependable at dispatching parallel subagents and sustaining them. It also reliably manages ongoing communication, both with long-running subagents and with peer agents like the artwork one.

After moving the lead to Claude Fable 5, the developer can re-evaluate whether the babysitting code is still needed.